Organization settings > Usage is the Claude Enterprise page for tracking usage and spending. It lists month-to-date spending for each member and the current spend limit status. On self-serve plans it also displays the credit balance, the prepaid pool that the organization shares. Limits can be adjusted on this page too, for example by raising a seat type's default or by increasing the limits of the members who reached it.